**Q: When a call fails in the Anthropic C# SDK because the server said no, how do I find out what kind of error it was and see the status and body?**

Two exception types carry that information. `AnthropicServiceException` means the service reported an error. It carries the parsed `ErrorType`, with values such as `InvalidRequestError`, `RateLimitError` and `OverloadedError`, when the response body names one.

`AnthropicApiException` is the form used for non-2xx responses, and it adds `StatusCode` and `ResponseBody`.

```csharp
try
{
    var message = await client.Messages.Create(parameters);
}
catch (AnthropicApiException e)
{
    Console.WriteLine(e.ErrorType);
    Console.WriteLine(e.StatusCode);
    Console.WriteLine(e.ResponseBody);
}
```

In this snippet `client` is an `AnthropicClient` and `parameters` is a `MessageCreateParams`. Both exception types derive from `AnthropicException`.